While her security scan sat interrupted, a mobile team lead committed a small fix. Now she asks for the scan to go on and worries about the findings already checked.

The Claude Security plugin's continue-scan recipe for Claude Code compares HEAD with the scanned commit recorded in `scan-meta.json`, using `git rev-parse HEAD`. When they differ, Claude is to tell her the current commit and the scanned one, and say that `/claude-security continue the scan` works again once HEAD is the scanned commit. If the run directory, `runDir`, holds `votes.json`, it adds that the findings verified so far are kept until then. It then stops.

Two other outcomes also end in a stop. If git fails, Claude reports what git printed and says the command works again once git can read the repository. If Claude Code refuses the git command, Claude says so, and that continuing works once she allows it.